Tasks given to Claude in voice mode, a beta announced by Anthropic on December 11, 2026, return their results in two ways. Claude tells the user about the results during the voice conversation itself. The finished work, such as a document, presentation or spreadsheet, is then something the user opens in the same chat where the request was made.